At a newsroom software company, an engineer manages Claude Models on Google Cloud (Anthropic managed) with Terraform. He is about to add a workspace for an archive search tool and asks an administrator what access his account needs.

With `platform = "google_cloud"`, the Anthropic Terraform provider authenticates with Application Default Credentials. Access depends on the account behind those credentials, which needs an IAM role on the project. Resources that act on the whole organization need a specific role, `roles/claude.admin`. Both `anthropic_workspace` and `anthropic_external_key` fall in that group, so this configuration requires it:

```hcl
provider "anthropic" {
  platform             = "google_cloud"
  google_cloud_project = "my-project-id"
  workspace_id         = "wrkspc_01AbCdEf23GhIj"
}

resource "anthropic_workspace" "archive" {
  name = "archive"
}
```

The administrator grants `roles/claude.admin` to the account that his Application Default Credentials represent, and he then applies the configuration.